A product manager at a help-desk software company is comparing clouds. Customers want to choose who holds their safety data, and she hopes that one platform offers this as a finished release instead of a beta.

The feature is Enterprise Frontier Safeguards (EFS) for customer traffic, which lets a company serving Claude keep eligible customers' safety data in a bucket that it or the customer holds. Switching clouds does not change its release stage. On the Messages API, it has Beta status on all five listed platforms:

- Claude API
- Claude Models on Google Cloud (Anthropic managed)
- Amazon Bedrock (bedrock-runtime)
- Claude Platform on AWS
- Claude Models on Google Cloud (Google managed)

Her roadmap should mark EFS as beta whichever she picks. The platforms do differ in supported models and setup steps, so those are the points worth comparing.